**Question:** We're on an Enterprise plan. I thought my skills and connectors would work in Claude in Chrome, but I seem to have the classic panel. Did I misconfigure something?

**Answer:** Probably not. The features you get in Claude in Chrome depend on which side panel you have. Your skills, plugins and connectors work in the Cowork side panel. On Enterprise plans, you have the classic side panel until an owner enables the Cowork side panel for you, so the next step is to ask an owner to turn it on. Until then, you can still reuse workflows in the classic side panel by saving them as shortcuts, which is that panel's way of repeating a task.